**Q: I've always assumed a flowchart means throwing away the detail, just boxes with three-word labels. If Claude charts our implementation process, do we lose everything the playbook explains?**

The detail can stay. In an interactive process flowchart that Claude creates, each phase can be a clickable card, and clicking it reveals the documentation behind that phase. A card can hold the full process overview and qualification criteria, the key activities and deliverables, common issues and success factors, and the timeline and resource requirements. Your team sees the overall flow first and opens a card when someone needs the specifics of one phase.